**Okta wants the redirect URI to match exactly, but Claude Desktop on 3P seems to use a random port for Workforce Identity sign-in. Are we stuck?**

No, you can pin the port. For an IdP that requires an exact registered redirect URI, such as Okta or PingFederate, set the `redirectPort` field of `inferenceVertexWorkforceOidc` to a fixed port in your managed configuration. Then register the resulting URI exactly in the IdP's OAuth client. With port 53180, for example, you would register:

```
http://127.0.0.1:53180/callback
```

If `redirectPort` stays unset, the operating system chooses a port on each sign-in to Google Cloud's Agent Platform (formerly Vertex AI), which suits only IdPs that allow loopback redirects on any port.